The `ppt-template` command in the financial-analysis plugin of Anthropic's anthropics/financial-services repository opens with a conditional step. If the user has not provided a template file, Claude is told to ask for one, and the command supplies the wording: "Please provide the path to your PowerPoint template file (.pptx or .potx)". The command adds that this template should contain the slide layouts and branding that the user wants to use. From that file, the command goes on to create a reusable PPT template skill.